**Q: What's bundled in Google Analytics by Markifact?**

Three components come with the Google Analytics by Markifact plugin for Claude: one connector and two skills. The connector is named Markifact, and it connects to `api.markifact.com`. The first skill is `getting-started`, which covers onboarding and guidance on the plugin's workflow. The second is `google-analytics`, which is for working with Google Analytics 4 (GA4) through Markifact. The plugin's page in the Claude marketplace lists all three under "What's included," with the connector first and the two skills after it.